**Summarized thinking: Claude Sonnet 5.5 compared with Claude Sonnet 5.6**

`display: "summarized"` is the Claude API option that returns a summary of the model's thinking. The two Sonnet versions deliver it at different moments. Claude Sonnet 5.5 streams each summary while the reasoning is under way. Claude Sonnet 5.6 holds each summary until the reasoning has ended, though the remainder of the response streams as before. The API raises no error over this difference. A client that streams from Claude Sonnet 5.6 needs updating so that it shows progress and doesn't time out while it waits.